**Q: I always leave my laptop open overnight so Claude Cowork can finish long jobs. Is that still necessary, or can I shut the lid?**

You can close it if the task runs in the cloud. Claude Cowork cloud tasks that you've started can keep running when you close your laptop. What they lose is access to your machine, because Claude needs the Claude Desktop app to reach things on your computer. If Claude Desktop is closed, the task keeps running but can't reach your local files.

So check what the job depends on. A cloud task that doesn't need anything on your computer can continue with the lid shut, while one that reads or writes files in your connected folders needs Claude Desktop open.